The `matter-update` skill in the litigation-legal plugin of anthropics/claude-for-legal exists to keep a portfolio of litigation matters current. Its stated reasoning is that "The portfolio only stays useful if it stays current." To that end the skill tries to make logging an update cheap, describing the goal as "two minutes of structured capture, no freeform drift."